# Runbook: getting a stuck Claude Code setup moving again

This runbook follows one developer through four snags, each addressed by a Claude Code release from July 2026.

The first snag comes before any session starts. Running `claude rc` from the home directory produces a workspace-trust error. Version 2.1.214 (July 18, 2026) reworded this error to explain that trust in the home directory is never saved and to recommend a project directory. The fix is to move first:

```bash
cd ~/projects/my-app
claude rc
```

Next, the developer has customized auto mode heavily and wants the original configuration back. Version 2.1.212 (July 17, 2026) added a command that restores the defaults after a confirmation prompt. Passing `--yes` skips the prompt:

```bash
claude auto-mode reset --yes
```

Later, a background session seems to be making no progress. It ran `/mcp` while no client was attached to it. As of 2.1.216 (July 20, 2026), `/mcp` and `/install-github-app` handled that situation by parking a "needs input" request in the agent view, the screen that lists background sessions. The developer opens the agent view and finds the request waiting there.

The last snag is a very long conversation. Running `/context` reveals whether it has outgrown the context window, because 2.1.216 added an explicit warning for that case. The developer then tries `/compact` and watches the result. The same release made a failed `/compact` display as an error, so a failure is visible on screen.

If any of these behaviors is missing, `claude --version` shows whether the installed release predates the change.